**Claude Mythos Preview thinks between tool calls on the Claude API, so it does on Foundry and Google Cloud's Google-managed service too, right? Mythos models are on those lists.**

Some Mythos models are, but Claude Mythos Preview is not. Interleaved thinking, the feature behind that reasoning between tool calls, is Available for Claude Mythos Preview on the Claude API. The model doesn't appear in the interleaved thinking lists for Claude Models on Google Cloud (Google managed), Microsoft Foundry (hosted on Anthropic) or Microsoft Foundry (hosted on Azure).

The Mythos entries on the Google-managed platform and on Anthropic-hosted Foundry are Claude Mythos 5.2, Claude Mythos 5.1 and Claude Mythos 5, all through the Messages API. Azure-hosted Foundry lists no Claude Mythos model for this feature.